**What Claude asks before building a diligence checklist**

How deep diligence should go depends on the deal's size and complexity, so Claude is instructed to ask about both before generating a checklist. The same opening questions cover the target (name, sector, business model), whether the deal is a platform acquisition, add-on, growth equity investment, recap or carve-out, any known issues to prioritize such as customer concentration or regulatory and environmental matters, and the target date for the letter of intent (LOI) or close. These scoping questions make up Step 1 of dd-checklist, a skill in the private-equity plugin of Anthropic's anthropics/financial-services repository.